**I want Claude's help with grant prospecting and reporting. Is there a walkthrough, and what does it have me set up first?**

Claude Academy has one named "Find funders and report on grants with Claude for Nonprofits." It opens with two pieces of groundwork: you create a map of where your organization's records are kept, and you create a voice guide. With those in place, the workflow follows a nonprofit through two jobs, finding funders and drafting a grant report. So the order is preparation first, then the funder search and the report draft. It is part of the Claude for nonprofits collection.